A company sells a helpdesk product and exposes its tickets through an MCP server. Customers who build triage agents in Claude Managed Agents have been pasting one shared key into every agent, so the helpdesk cannot tell which agent made a call.

Workload authorization grants, in beta and available by request, let each agent get access under its own identity. A grant is a short-lived JSON Web Token (JWT) that names an agent and the organization behind it. The exchange has three steps:

1. Anthropic sends the grant to the token endpoint of the helpdesk's OAuth authorization server.
2. The authorization server verifies the grant.
3. It returns an access token, which the agent uses with the MCP server.

The helpdesk team's work is to configure its authorization server to accept and check these grants.